**Q: Three of us have a Slack group DM and we added Claude to it. When it does something in one of our tools, is it acting as me, since I'm the one who tagged it?**

No. In a group DM that includes Claude, Claude Tag acts with its own service accounts, just as it does in Slack channels, and not as any one person in the conversation. An organization Owner provisions that identity, which gives Claude its own account in each system: the Claude app in Slack, the Claude GitHub App on GitHub, and a service account in every other connected tool. Its actions are attributed to those accounts. One exception applies: if you allow Claude to use your own claude.ai connectors for a task you requested, it can use them for that task.